**Replacing hard-coded weather with live data**

Omar builds scheduling software for a landscaping crew. His prototype assistant tool returns the same canned "sunny" text every day, and he wants real forecasts behind it.

The Java weather server tutorial for the Model Context Protocol (MCP), built on Spring AI, shows the pattern. Its `WeatherService` class queries the National Weather Service API through a `RestClient`, a REST client created once in the constructor:

```java
private final RestClient restClient;

public WeatherService() {
    this.restClient = RestClient.builder()
        .baseUrl("https://api.weather.gov")
        .defaultHeader("Accept", "application/geo+json")
        .defaultHeader("User-Agent", "WeatherApiClient/1.0 (your@email.com)")
        .build();
}
```

The base URL is `https://api.weather.gov`. Two default headers are set: `Accept` with `application/geo+json`, and `User-Agent` with a client name and a placeholder email address. Omar's `@Tool` methods belong in the same class. The project lists `spring-web` as a dependency and requires Java 17 or higher and Spring Boot 4.1.x or higher.